An insurance agency's integrator is asked to check how Zoom Phone is configured for one set of staff, the claims team, and to change one of the rules that apply to them. He needs to know what he can read and what he can change.

The Groups tag of the Zoom Phone API has three operations:

```
GET   /phone/groups/{groupId}/policies/{policyType}   GetGroupPolicyDetails
PATCH /phone/groups/{groupId}/policies/{policyType}   updateGroupPolicy
GET   /phone/groups/{groupId}/settings                getGroupPhoneSettings
```

A group policy is addressed by both `groupId` and `policyType`. GET on that path returns the policy's details, and PATCH updates it. The group's phone settings are read with GET on the `/settings` path, and the tag lists no other method for that path. This inventory is in the Phone reference of the partner-built Zoom plugin (anthropics/knowledge-work-plugins), which says that scopes are defined per operation and should be checked on the API Hub operation page.